**Q: My managed MCP server in Claude Desktop vanished on all machines. It has no top-level `command`, and `platformOverrides` has `windows` and `darwin`. Why?**

The name `windows` is the cause. As of Claude Desktop v5.1231.0 (2026-11-10), a local `managedMcpServers` entry without its own `command` was dropped on every device in two cases:

1. `win32`, `darwin` or `linux` in `platformOverrides` had other values, such as `args`, but no `command`.
2. `platformOverrides` held any other name, such as `windows`, unless all three of `win32`, `darwin` and `linux` had a `command`.

Rename `windows` to `win32` and check that each override you list includes a `command`. If every entry in the list gets dropped, the app also blocks plugins' MCP tools.